**Q: Our Owner says Claude Tag is provisioned for the On-Call Kit. How do I confirm it worked?**

Run two checks from the on-call channel, replacing `{{repo}}` with your repo:

```
@Claude what can you access from this channel?
@Claude read ONCALL.md from {{repo}}
```

The first should return a list matching what the admin attached to the access bundle, Claude Tag's own service-account credentials. If the second shows that Claude can read the repo, the On-Call Kit's Phase 4 gate passes and routines can be installed. When either check fails, the bundle is missing that piece. Send the admin the specific gap rather than the whole checklist again.